**I'm new to tool use with the Claude API. One of my tools takes a deeply nested object, and the schema alone feels hard to follow. Can I show Claude what a good call looks like?**

Yes, through `input_examples`. It is an optional field on a tool definition, and its value is an array of example input objects. Each object is a concrete, valid input for the tool, and together they show Claude how to use the tool more effectively.

Your case is one that the field suits well. Complex tools gain the most from it: those with nested objects, those with optional parameters, and those whose inputs are sensitive to format. A clear `description` still matters most, so write that first and add examples as a supplement where the input is complicated.